The Zoom Video SDK is about 75 MB on iOS and on Android, according to the SDK Size Optimization guide in the Zoom plugin for Claude, which lives in Anthropic's `knowledge-work-plugins` GitHub repository. The guide gives this as a single approximate figure covering both mobile platforms. It treats the Zoom Meeting SDK differently, listing separate sizes for each platform and CPU architecture configuration.